What should stay fixed when a Claude API conversation moves to a different model? The tools, the system prompt and all previous messages should be sent just as before. The exception is when the destination model doesn't accept system messages, and any switch might select a model like that. Otherwise, edits risk a 400 error on models with preserved thinking, where returned thinking blocks are tied to the content before them and tested by the prefix check.